**Supplying cost rates from an app that embeds Claude Code**

An application that embeds Claude Code may want cost figures reported at rates of its own. From Claude Code v2.1.246, that is possible if the application sets `CLAUDE_CODE_PROVIDER_MANAGED_BY_HOST`. Its rates act as a fallback, because any managed source that already defines pricing wins and the host's table goes unused. The host passes the table as `modelPricing` through the SDK's `managedSettings` option.